An associate lawyer who takes on endless delegated tasks and finishes them in minutes is the comparison Greg Siskind, Founder of Siskind Susser PC, used for Thomson Reuters' AI platform. Colin Calvert, Partner at Fisher Phillips, said of the same product, "CoCounsel will become a foundational tool for our firm." He added that it frees his time for higher-level, more strategic work. Both appear in Anthropic's case study on Thomson Reuters.